Who gets told when data is accessed, the vendor or the dealership? A developer building a chat assistant for car dealerships needs the answer before designing a per-dealer history page.

For a company that offers Enterprise Frontier Safeguards (EFS) to its customers, the vendor does. Access Transparency records are delivered to the vendor's Compliance API Activity Feed, and dealerships don't receive them directly. To work out which dealer a record concerns, the vendor reads `user_profile_id` first. Without it, `resource_details.id` holds a message ID to match against the vendor's own log. A record missing both fields names no customer.

```python
def dealer_for(record, message_log):
    if record.get("user_profile_id"):
        return record["user_profile_id"]
    message_id = (record.get("resource_details") or {}).get("id")
    return message_log.get(message_id) if message_id else None
```

In this Python helper, `message_log` is the vendor's own mapping from message IDs to user profile IDs.